A veterinary-scheduling startup is about to create a fresh group of Azure Kubernetes Service (AKS) nodes for the component that filters its agents' outbound traffic. The developer recalls that a previous pool answered name lookups locally although nobody had asked for that.

That was probably LocalDNS, a DNS proxy on each node that AKS might enable automatically. It matters for self-hosted Claude Managed Agents: in the `closed` and `gateway` egress modes, a sandbox able to reach LocalDNS doesn't start. It must be off in every pool that can run sandboxes or the egress gateway, so this pool counts.

For a new pool, save Microsoft's LocalDNS configuration template as `localdns.json` and change its top-level `mode` to `Disabled`. Then add this flag to the `az aks nodepool add` command that creates the pool:

```bash
--localdns-config ./localdns.json
```